**Reviewing a Go pull request that rebuilds Claude request params from raw JSON with `param.Override`. Should I ask for a change?**

Ask for `param.SetJSON` if the project's Anthropic Go SDK version has it, which means v1.20.0 or later. For reconstructing request parameters from raw JSON, it's preferred over the more general `param.Override[T](any)` for two reasons: nobody has to spell out the type parameter, and the call makes the round-trip intent explicit. It lives in the SDK's `param` package:

```go
import "github.com/anthropics/anthropic-sdk-go/v2/packages/param"

// b is the stored JSON, params is an anthropic.MessageNewParams
param.SetJSON(b, &params)
```

After that call, a `MessageNewParams` value is sent as the JSON in `b`, even if later code changes its body fields.